# Questions and answers: Claude Tag can't open a pull request

**Claude says GitHub returned a 403 when it tried to open a pull request from a channel. Where do I look?**
Go in order. First confirm that the GitHub organization owning the repository shows **Connected** at claude.ai/admin-settings/source-control. Next confirm that the repository appears in the **Claude's access** table on the channel's page in Claude Tag admin settings. Last, because the 403 came on a pull request (the same goes for a push or a comment), check that the repository isn't marked **Read-only**. The same ordered list applies when Claude replies "That environment or repo isn't configured for Claude Code".

**The channel's table shows Read-only. How do I let Claude write?**
Select **Read and write** where the repository's level was set.

**How would it have become Read-only on the GitHub page?**
An Owner or Claude Tag admin opens the **Claude's connectors** tab, opens **GitHub**, and finds the place's **Access** column, a place being Slack, a workspace or a channel. They select the repository, select **Read-only** in the menu beside it, and click **Save changes**. Moving a repository that was already picked there to **Read-only** takes two saves: clear it and click **Save changes**, then select it again with **Read-only** and click **Save changes**.

**How do I confirm that GitHub access works?**
Check that the organization reads **Connected** in the **GitHub** section at claude.ai/admin-settings/source-control. Then open a draft pull request from a test channel, which tests the setup end to end.